**I thought only Owners could clear attestations. Did a regular attester really do it?**

That is possible. On the Security posture page in claude.ai, a member who can attest can also clear an attestation.

The control sits in the control's details: open the actions menu at the end of the attestation's line and choose **Clear attestation**. On some attestations a button with a trash icon takes the menu's place, for example on an attestation that has ended on an automatic control or an information-only control. The page asks for confirmation, and the Activity Feed records the clear. Make sure everyone who can attest knows the cost: clearing permanently deletes the comment, even a hidden one, and ends an attestation that is still in effect.